**Q: So I've been playing with the computer toolset in the Claude API beta, and I'm wondering: to move ten rows down a list, does it take ten separate key calls, or is there something neater?**

One call can do it. `BetaComputerKeyInput`, the input of the `key` action in the Claude API beta Messages reference, takes `text`, a string with the key or key-combination to press, plus an optional `repeat`. The `repeat` field is a number or null, and it sets the number of times to repeat the key press. Its default is 1, its minimum is 1 and its maximum is 100. Ten presses of Down look like this:

```json
{"text": "Down", "repeat": 10}
```